**I've built agents before, and the hard parts were always speed, spend and knowing whether the thing works. Does Anthropic's commerce blueprint have any write-up on those?**

A companion guide covers them. Alongside the commerce agents blueprint that it announced on Sep 2, 2026, Anthropic points to a guide that walks through the architecture, the techniques for latency and cost, and how to evaluate an agent. Your three concerns map to latency, cost and evaluation. The blueprint itself is the working reference for building two agents with Claude: a shopping agent that acts for the customer and a merchant agent that acts for the store.